**Calling a Zoom MCP tool by the wrong name or on the wrong server**

Using an incorrect tool name, or sending a call to the wrong Zoom MCP server surface, produces a specific protocol error. Running `tools/list` again and taking the live tool names that the endpoint currently reports is the remedy given in the Zoom plugin's MCP error reference (anthropics/knowledge-work-plugins). That reference identifies the error as code `-32602`, whose message reads `Can not found tool: ... in this MCP Server`.